While writing the start command for a mobile app's crash-analysis agent, an engineer pauses. The image already contains the helpers for cloning code and for outbound traffic, and she can't tell whether they get called on their own.

That depends on how the image starts its worker, the process that runs the agent's tools. In a custom sandbox image for a self-hosted Claude Managed Agents server, the two scripts have to run before the worker, so both go in front of its command:

```bash
cma-with-egress cma-with-repositories ant beta:worker run ...
```

`cma-with-egress` points the session's tools at the egress gateway, if the server runs one. `cma-with-repositories` clones the session's repositories.

There is one exception. If the image runs `kubernetes/sandbox/worker.sh` from the release archive, skip this step, because that script already starts the worker with both wrappers in front.